**Briefing: CodeRabbit's planning layer on Claude**

On May 27, 2026, Anthropic published "How CodeRabbit used Claude to build an agent orchestration system," an entry in its series "How startups build with Claude." The article covers a layer that CodeRabbit built on Claude and placed between a coding request and a coding agent. That layer produces a structured coding plan, and the team can review the plan before any code is generated.

**The company.** CodeRabbit is an AI code review platform, founded in 2023 by its CEO, Harjot Gill. Its stack is the Claude Platform and Claude Code. The article put its scale at 2 million pull requests reviewed per week across more than 15,000 customers.

**The problem.** CodeRabbit's team studied AI-generated pull requests across its customer base. The failure it saw most often was code that compiled and passed its tests but still did not solve the problem it had been built to solve.

**The response.** CodeRabbit inserted a planning system in front of code generation. The system coordinates multiple Claude models, which analyze requirements and bring assumptions to the surface. Its product is a structured execution plan stating what should be built and which constraints the work has to satisfy.

**The reasoning.** The team's working thesis has two parts. First, the quality of the planning determines the quality of the output. Second, as code generation gets cheaper, moving in the wrong direction gets more expensive.